A product manager wants to know how a feature performed last week, but she cannot write database queries and the data scientists have a queue. At Block, the company behind Square, Cash App and Afterpay, this is a case codename goose handles. Goose is Block's open source AI agent, deployed internally with Claude in Databricks as the default model. Anthropic's case study describes three steps: the model writes SQL, the query language for databases; it sends that SQL to the data endpoint; and it brings back insights. Because the model does the writing and sending, someone without SQL knowledge can solve their own data problems. Product teams and non-technical employees at Block can answer data questions this way without waiting for data scientists.